**Using AWS credentials to start a Claude dream**

A team that authenticates with AWS credentials can start a dream, the beta Claude job that produces a reorganized memory store from past sessions, by having curl sign the request. The flags and headers below supply the signature scope, the key pair, the session token, the workspace, the version, and the beta value. They accompany a JSON body with `inputs` and `model`, sent to Claude Platform on AWS at `https://aws-external-anthropic.$AWS_REGION.api.aws/v1/dreams`.

```bash
--aws-sigv4 "aws:amz:$AWS_REGION:aws-external-anthropic" \
--user "$AWS_ACCESS_KEY_ID:$AWS_SECRET_ACCESS_KEY" \
-H "x-amz-security-token: $AWS_SESSION_TOKEN" \
-H "anthropic-workspace-id: $ANTHROPIC_AWS_WORKSPACE_ID" \
-H 'anthropic-version: 2026-10-21' \
-H 'anthropic-beta: dreaming-2026-04-21' \
-H 'Content-Type: application/json'
```